A new hire on an infrastructure team has listed the credentials in a vault with Terraform and now wants to know where to look for how each one authenticates. In the Anthropic Terraform provider (public beta), the `anthropic_beta_vault_credentials` data source returns credentials in a list named `items`, and `items.auth` holds the authentication configuration for each credential. Three nested attributes sit under it, all read-only: `environment_variable`, `mcp_oauth` and `static_bearer`. Under `environment_variable` she finds the variable's name along with where and on which hosts the secret value is substituted. Both `mcp_oauth` and `static_bearer` include `mcp_server_url`, the URL of the MCP server that the credential authenticates against. Because the attributes are read-only, she can inspect them through this data source but not set them.